**Build, submit, poll, read: the order of a Rust batch job**

Getting answers for a group of prompts from Claude's Message Batches API follows a fixed order in the Anthropic Rust SDK:

1. Prepare the entries as `BatchCreateRequest` values.
2. Send them with `batches.create(requests).await?`.
3. Check progress with `batches.retrieve(&batch.id).await?` and keep checking until the batch has ended, which can take up to 24 hours.
4. Fetch the outputs with `batches.results(&batch.id).await?`.

Steps two through four are all method calls on the same value, which comes from the client:

```rust
let batches = client.messages().batches();
```